Job seekers paste lengthy résumés into an interview-practice app on Claude Opus 5.5. Wanting the pasted text to drop out after one reply, the developer adds `clear_at` to that user message and receives `clear_at is only permitted on role 'system' messages`. A second experiment, a coaching note marked `"clear_at": "once"`, fails with `Input should be 'next_user_message' or 'never'`.

In the Messages API, `clear_at` is valid only on `role: "system"` messages, so user and assistant turns cannot be scoped this way. It accepts exactly two values. With `"never"`, the default, the text reaches the model on every request that includes the message. With `"next_user_message"`, the message is turn-scoped and stops rendering once a later user message exists.

```json
{ "role": "system", "clear_at": "next_user_message", "content": "Ask one follow-up question." }
```

The field is in beta and requires the `mid-conversation-system-clear-at-2026-08-21` header.